**Is there a Todoist plugin for Claude, and where do I find it?**

Yes. Todoist has a listing in the Claude marketplace at claude.com/marketplace/plugins/todoist. The listing describes the plugin in one line: "Search, complete, and manage your tasks in Todoist." An "Add to Claude" link on that page is how you add Todoist to Claude, and it opens in a new tab. Below the description, the page names the tools that the plugin provides, such as `find-tasks`, `complete-tasks` and `add-tasks`.